A podcast-transcript search service exports a month of Claude usage, yet its script ends up with only the first part of the period.

The script stops after one page. Both endpoints of the legacy Usage and Cost API for Claude Console organizations, `/v1/organizations/usage_report/messages` and `/v1/organizations/cost_report`, paginate large datasets. After the first request, check `has_more`. When it is `true`, send the same request again with the response's `next_page` value in the `page` query parameter. Keep going until `has_more` is `false`.

If the first response included `"has_more": true, "next_page": "page_xyz..."`, the follow-up in cURL is:

```bash
curl "https://api.anthropic.com/v1/organizations/usage_report/messages?\
starting_at=2025-01-01T00:00:00Z&\
ending_at=2025-01-31T00:00:00Z&\
limit=7&\
page=page_xyz..." \
  -H "anthropic-version: 2026-10-21" \
  -H "x-api-key: $ANTHROPIC_ADMIN_KEY"
```

The response field is named `next_page`, while the request parameter is named `page`.